"Should this generated JSON go in `.gitignore`?" asks a new hire at a furniture retailer, after the first sync of the team's Claude Managed Agents definitions.

It should be committed. The file is `claude-lock.json`, where `ant apply` (Anthropic CLI, `ant` 2.18.0 or later) records the ID of each resource. The next run uses it to update those same resources instead of creating duplicates. The first run writes it in the directory where the command runs, so that directory should be the repo root.

```sh
ant apply agents/summarizer.md environments/cloud.yaml
git add claude-lock.json
```

The new hire also wants to bring in an assembly-help agent that a colleague made with an SDK. That is not possible. A resource created in the Console, with `ant beta:agents create` or with an SDK cannot be adopted, and a file describing it creates a second one.